Port 8080 on Tomás's shared build server already belongs to a dashboard, and a metrics tool holds 8081. He administers the machine and has to fit Claude Code's self-hosted Agent Proxy onto it without moving either service.

The Agent Proxy opens two listeners, and each has an environment variable that the proxy reads at startup. `SELF_HOSTED_AGENT_PROXY_LISTEN_ADDR` sets the main listener's address and defaults to `:8080`. `SELF_HOSTED_AGENT_PROXY_HEALTH_ADDR` sets the health listener's address and defaults to `:8081`. Either one accepts `host:port` or just `:port`.

```bash
export SELF_HOSTED_AGENT_PROXY_LISTEN_ADDR=:9443
export SELF_HOSTED_AGENT_PROXY_HEALTH_ADDR=:9444
```

Tomás can't save a port by giving both the same number, because the health listener must be on a different port than the listener. His `:9443` also names no loopback IP address, so that listener needs TLS set up before the proxy will start.